`metadata.uid`, `metadata.event_code`, `metadata.tenant_uid` and `unmapped.organization_id` are filled by plain copying whenever an Anthropic Compliance API Security posture activity is mapped to the Open Cybersecurity Schema Framework (OCSF) 1.6.0. They take the activity's `id`, `type`, `organization_uuid` and `organization_id`, in that order, with no conversion. An attribute is left out when its field is absent or `null`. This excerpt uses sample values:

```json
{
  "metadata": {
    "uid": "activity_01Kp5RvNd8Wc3TgMy6BxQf4Z",
    "event_code": "org_security_control_attestation_updated",
    "tenant_uid": "91012d09-e48b-438e-a489-1bebfd8fa6f9"
  },
  "unmapped": { "organization_id": "org_01JuY4bkwkH1x4PodBJaWmh2" }
}
```